`/terminal-setup` is the Claude Code command that enables Shift+Enter for typing newlines. It works in IDE terminals, Warp, and Alacritty. Apple Terminal is not supported by `/terminal-setup`. On the choice of terminal itself, the Claude Code team recommends Ghostty, for two reasons: it offers synchronized rendering and 24-bit color.